The Cowork & Code step of the import wizard in Claude Desktop on 3P (Claude Desktop on a third-party provider) handles Claude Cowork and Claude Code sessions that are already on the computer. Sessions are copied, not moved, and the user chooses how far back to go. The step isn't available if an admin limits import to specific organizations. Cowork and Code sessions in the cloud aren't imported, so that work must be finished or downloaded before the cutoff date, the last day users can access work in claude.ai.